`CodeHost` is a Claude Code tool that acts under your name on a code host. It can post a comment, resolve a thread, or re-run a failed GitLab or Azure DevOps check. The tool is available during a `/ship` or `/steward` watch on GitLab, Bitbucket, or Azure DevOps, but not during a limited watch. It requires Claude Code v2.1.348 or later.